**Q:** We standardize on a different HTTP library and don't want OkHttp on the classpath. If I depend only on the core module of Anthropic's Java SDK, what do I actually get?

**A:** You get the main SDK without OkHttp. The `anthropic-java-core` artifact carries the core logic of the Anthropic Java SDK and has no OkHttp dependency. It exposes `AnthropicClient` and `AnthropicClientAsync`, along with their implementation classes, and every one of them can run on any HTTP client. What core doesn't give you is `AnthropicOkHttpClient` or `AnthropicOkHttpClientAsync`, since those belong to the separate `anthropic-java-client-okhttp` artifact. For your own HTTP library, write a class that implements the `HttpClient` interface and construct `AnthropicClientImpl` or `AnthropicClientAsyncImpl` with it.